A backend developer at a logistics company has been asked to approve a teammate's change to the billing service, a part of the code she has never touched. She opens the browser diff, scrolls through it, and cannot tell whether the failure cases are handled properly.

Claude Code, Anthropic's coding agent, has a command for this job. Reviewing or summarizing a pull request with it suits an unfamiliar area of the codebase particularly well. There is one prerequisite: the GitHub CLI must be authenticated. She does that a single time in her terminal:

```
gh auth login
```

Inside Claude Code she types `/pr` followed by the pull request's URL, and then asks her question in plain words:

```
> /pr https://github.com/example/api/pull/4471
> is the error handling solid?
```

For later pull requests, `/pr [URL]` and a question are all she needs.